A review queue for connector requests in Claude Enterprise has to show pending items and then record a decision on each. Showing members' requests, along with connectors, blocks, and custom role allowances, needs `read:connectors`. Approving, denying, blocking, and unblocking need a scope whose name ends differently, `write:connector_requests`. Both are Enterprise Admin API key scopes for the Connectors API, which is in beta.